**Q:** A circular reference warning in a three-statement model always means something is broken, correct?

**A:** Not always. The 3-statement-model skill in Anthropic's anthropics/financial-services repository lists circular reference warnings among common formula issues but says they may be intentional for interest calculations. The other issues it tells Claude to watch for are mixed absolute/relative references that give incorrect results when copied across periods, #REF! errors from broken links to external files or deleted ranges, #DIV/0! errors from division by zero in early periods before revenue ramps, and inconsistent formulas across projection columns. For that last problem, the skill suggests pressing Ctrl+\ to find the differences.